**Update Federation Issuer and archived issuers**

Update Federation Issuer (`POST /v1/organizations/federation_issuers/{federation_issuer_id}`) in the Claude API does not operate on archived issuers. A federation issuer is an external OIDC identity provider registered with an organization, and once it is archived it cannot be updated. Calling the endpoint with the ID of an archived issuer returns HTTP 400. The way forward is to create a new issuer rather than trying to edit the archived one.